**My Managed Agents sandbox printed its API key variable and the value isn't my key, yet the API calls succeed. How?**

That is the vault working as designed. In Claude Managed Agents (beta), an environment variable credential gives sandbox code a placeholder rather than the secret. Managed Agents substitutes the real value only in outgoing HTTPS requests, and only to hosts that the credential allows. The model therefore has no direct access to the key.

One leak path remains: a service can send the secret back. An endpoint that echoes request headers, for example, returns the real key in its response. This credential type is not available with self-hosted sandboxes.